Every Monday, the newsletter agent at a neighborhood bookshop asks again which authors the owner refuses to feature. The developer has been pasting last week's answers into the first message of each run by hand.

The forgetting is normal in Claude Managed Agents: by default, one session has no view of what the agent learned in the sessions before it. The feature that carries knowledge forward is the memory store, a collection of small text documents that is scoped to a workspace and outlives any single session. It is in public beta under the `agent-memory-2026-07-22` header, which the SDK sets on memory store calls.

The developer creates a store once with `client.beta.memory_stores.create(...)` in Python and lists it in `resources[]` whenever a session is created. What the agent writes there this Monday is available the next. Credentials, API keys and tokens must never be stored in it.